A consultant maintains Terraform code for two clients. One wants a spending ceiling on an individual employee, the other on a project workspace, and he needs to know how to point a cap at each target.

In the Anthropic Terraform provider (public beta), the `anthropic_beta_spend_limit` resource names its target through `scope`, which has three optional nested blocks. The `user` block takes `user_id`, the tagged ID of the member the limit applies to. The `workspace` block takes `workspace_id`, the tagged ID of the workspace the limit applies to. The `organization` block has no attributes listed.

```terraform
scope = { user = { user_id = "user_01WxYzAbCdEfGhJkMnPqRsTu" } }
```

```terraform
scope = { workspace = { workspace_id = "<workspace_id>" } }
```

Claude Enterprise organizations use `user`, while Claude Console organizations use `organization` and `workspace`, which are in an early access preview for API use. Other combinations return 400.